The `build-mcp-server` skill in Anthropic's mcp-server-dev plugin instructs Claude to load Claude-specific context first. Before it answers questions or scaffolds anything, Claude is to fetch `https://claude.com/docs/llms-full.txt`, which is the full export of the Claude connector docs. The skill's reasoning is that the Model Context Protocol (MCP) spec is generic, whereas Claude has additional auth types, review criteria and limits, and the guidance given to the developer should reflect Claude's actual constraints.